**How an updated plugin reaches an SSH host that doesn't update**

A newer plugin version can turn up on an SSH host although Claude Code performs no automatic plugin updates there, as with Claude Desktop on third-party (3P) before version 20.3155.0 (before 19.39161.0 with the Enterprise Admin Console). The update took place on the user's device, in a local Code session. It then traveled because Claude Desktop copies the plugins that are enabled on the device to the host at the start of an SSH session.